Two interrupted runs puzzled Mei, a technical writer using Claude Code to review a manual. In the first, an overload hit a subagent (a helper agent Claude delegates work to) and Claude still reported half of its findings. In the second, Claude got only `Agent terminated early due to an API error`.

The difference is what the subagent had produced. When a rate limit, overload, or server error interrupts a foreground subagent that already wrote text output, Claude receives that partial output marked as incomplete in place of the error. Mei's first subagent had written notes, so they came through.

Her second subagent had only made tool calls and written no text, and that case gets the error message. In v2.1.199 specifically, a subagent with only tool calls returned an empty partial result instead of the error.